A weekend hackathon at a grocery-delivery company has forty engineers signed up, and each needs to join the company's Anthropic organization before building prototypes with Claude. The organizer has their addresses in a list and no wish to type them into a form one at a time.

Invites are part of the Admin API, the part of Claude Platform that manages the organization rather than sending messages. One call takes an email address and the role for the invited person, so a short Python loop handles the sign-up sheet:

```python
signups = ["ana@example.com", "ravi@example.com"]
for address in signups:
    client.beta.organization.invites.create(email=address, role="developer")
```

The accessor `client.beta.organization` exists in SDK releases from August 26, 2026 on. The default client picks up its credential automatically: an Admin API key (`sk-ant-admin...`) from `ANTHROPIC_API_KEY`, or an `org:admin` OAuth token from `ANTHROPIC_AUTH_TOKEN`.